**App Attest in the Simulator**

*`.appAttest` doesn't work for me in the Simulator. Did I misconfigure something?*

The Simulator can't perform App Attest under any configuration. App Attest, Apple's service for proving an app build is genuine, needs a physical device, and hardware lacking a Secure Enclave can't do it either. With the beta Claude for Foundation Models Swift package, use a Developer API key in the Simulator and attestation on a device:

```swift
// Simulator
ClaudeLanguageModel(name: .sonnet5, auth: .apiKey("YOUR_API_KEY"))

// Physical device
ClaudeLanguageModel(name: .sonnet5, auth: .appAttest(clientID: "clid_..."))
```

The destination matters too: this authentication is offered only when the app sends requests to the Claude API at `api.anthropic.com`.